**Q: I found openapi.v2.json in the zoom/api repo. It's for v2, the current API, so I assume it's up to date and complete?**

That assumption is mistaken. According to the OpenAPI reference in the partner-built Zoom plugin (anthropics/knowledge-work-plugins), openapi.v2.json in github.com/zoom/api is the official spec for Zoom API v2, and v2 is the current API, but the spec file itself is deprecated. It was last updated in November 2018. Its format is Swagger 2.0, written as JSON, and it describes only about 103 endpoints, which the reference calls a subset of the full API. So the version label refers to the API that the file describes, not to how recently the file was maintained.